Hardening the Python orchestration mode example for the Claude API is a matter of sturdier execution: an isolated interpreter, a durable store, a hard cap on subagents. The design on top stays as it is. You still tell the model when the mode starts and ends, still grant permission to fan out in the orchestration tool's description, still keep a journal, and still run a second pass that tries to refute results. Those carried-over pieces are the mode reminders, standing consent, journaling, and the verification wave.